**Q: How does Claude's PowerPoint skill say a deck should be organized? Is there a standard outline?**

The pptx skill, a set of slide-making instructions for Claude in Anthropic's anthropics/skills GitHub repository, starts from one rule: each slide carries one message. A deck then advances theme by theme and message by message.

For the overall outline, the skill names the pyramid as a common structure. It has four parts, in order:

1. The main message, stated up front.
2. An executive summary that previews the sections to come.
3. The sections themselves.
4. A conclusion, usually with next steps that act on the findings.

The skill presents the pyramid as common, not as the only permitted shape.